**My request wrapper always sets `temperature`. I pointed it at `claude-sonnet-5` and now I get a 400. What broke?**

The `temperature` field is a cause of exactly that error. Claude Sonnet 5 responds with a 400 error when a request sets `temperature`, `top_p`, or `top_k`. Swapping one for another won't help, because all three sampling parameters are rejected in the same way. The fix is to leave them out of requests to `claude-sonnet-5`. If your wrapper serves several models and fills in these fields automatically, change it to omit `temperature`, `top_p` and `top_k` whenever the target is Claude Sonnet 5.